Priya checks facts for a trade magazine. When a writer hands her a draft prepared with Claude's help, she needs to trace each statement to a page, see when that page was published, and read the passage that supports it.

The AWS Web Search plugin, listed in the Claude marketplace, returns results with the pieces she needs. Every result carries four items:

- a title
- a URL
- a publication date
- an extract relevant to the query

According to the plugin's listing, these fields are there "so Claude can cite every claim." For Priya, the URL leads to the original page, the title identifies it, the publication date shows how old it is, and the extract shows the text that relates to what was searched.